Claude Cowork's interactive elements are what new teams should lean into, according to Jamf software engineer Nick Benyo. He listed the task list, the ask-question feature and the MCP calls visible on the side. In his Q&A with Anthropic, he also advised looking for high-value knowledge work that has structure: a checklist to get through, inputs to collect, data to pull in and outputs to produce. On where to begin, he said: "Don’t overthink the first skill. Pick a workflow that’s annoying, structured, and repeatable, and build it."